**Threshold compaction leaves the next step to the application**

Threshold compaction is a beta Messages API feature, enabled with a `compact_20260112` edit and the `compact-2026-01-12` header, in which the Claude API summarizes older context once input tokens reach a threshold. After the summary arrives in a `compaction` block, the application has two options. It can continue from the summary alone, appending each response and carrying on. Or it can keep recent turns word for word, which involves pausing after compaction and reinserting those turns after the block.